Marta manages laptops for an architecture firm. After a rollout in November 2026, she wanted to know which new controls she had gained and how to write them without device management. Claude Desktop v5.11492.0 (2026-11-12) listed five new managed configuration keys, named here as MDM keys for plist or registry deployment:

* `remoteFileDownloads` (beta, enum): SSH and WSL file downloads. Versions 5.1231.0 and later already read it.
* `autoModeClassifierModel` (string): the Auto mode classifier model.
* `builtinBrowserClientCertificateHosts` (string array): sites allowed a client certificate in the built-in browser and preview panes.
* `enforceConsoleSignInOrgList` (boolean): enforces Required organization for Claude Console sign-in.
* `deploymentLogo` (string): the deployment logo.

The equivalent JSON shape was:

```json
{
  "codeSurface": { "remoteFileDownloads": "<all|limited|none>" },
  "workspace": { "autoModeClassifierModel": "<string>" },
  "builtinBrowser": { "clientCertificateHosts": ["<string>"] },
  "authentication": { "enforceConsoleSignInOrgList": "<boolean>" },
  "appearance": { "deploymentLogo": "<string>" }
}
```

Two keys ignored local-file, bootstrap-server and Admin Console values: `builtinBrowserClientCertificateHosts` needed machine-wide device management, and `enforceConsoleSignInOrgList` needed a device profile.